# Checklist before adopting workload authorization grants

Workload authorization grants (WAG) let an agent in Claude Managed Agents authenticate to an OAuth-protected MCP server under its own identity, with no secret to store. Go through these items before you add a `wag` credential to a vault.

- [ ] **Beta status is understood.** WAG is in beta on every model and is offered through Managed Agents on the Claude API. Your organization has to request access.
- [ ] **Requests carry the header.** Send `anthropic-beta: managed-agents-2026-04-01`.
- [ ] **Any identity provider is named in the access request.** Controlling which agents get access through an identity provider is in beta, and mentioning the provider when you request access is how you receive integration details.
- [ ] **The server's address qualifies.** `mcp_server_url` can't lead to an MCP tunnel. It needs a public ASCII hostname on the default port, with no dot at the end of the hostname and no username or password, within 2,047 characters.
- [ ] **Data handling terms are known.** The feature isn't eligible for zero data retention (ZDR), apart from self-hosted Managed Agents under Legacy ZDR. Sessions are stateful resources, and their transcripts remain until you delete them. It isn't eligible for HIPAA either, which holds for all Managed Agents sub-features. These terms apply to `/v1/agents`, `/v1/sessions`, and `/v1/environments`.
- [ ] **The test plan doesn't depend on credential validation.** Managed Agents has a validation endpoint for OAuth credentials, but `wag` credentials aren't supported by it. Plan to test by running a session instead.